Hana analyses audience reaction for a film distributor and asks Claude to label tweets "Positive" or "Negative". One tweet makes her pause: "Yeah, sure, that was the best movie I've seen since 'Plan 9 from Outer Space'". The words read like praise, but Plan 9 is famously terrible, so the tweet is sarcastic and negative.

Sarcasm is the challenge in this sentiment task, since the surface wording points to the wrong label. Examples added to the prompt show Claude how to respond correctly. Hana includes one sincere tweet and one sarcastic one:

```
<sample_input>
Great game tonight!
</sample_input>
<ideal_output>
Positive
</ideal_output>
<sample_input>
Oh yeah, I really needed a flight delay tonight! Excellent!
</sample_input>
<ideal_output>
Negative
</ideal_output>
```

The second pair demonstrates that cheerful words can carry a negative meaning.